The Features overview and the Models overview are two separate Claude Platform pages with different jobs. The first is for browsing: it presents all Claude capabilities, including tools, context management and structured outputs. The second is for comparing: it sets Claude models against each other by capability and cost. A developer opens the Features overview to learn what Claude can do and the Models overview to decide which model to call.